**Two skills in one Claude marketplace plugin**

Choosing among Coinbase products and connecting to hosted Coinbase MCP (Model Context Protocol) are two jobs, and one plugin in the Claude marketplace has a skill for each. Product selection and setup begin with the skill called `coinbase`. Connection and access verification belong to the skill called `coinbase-mcp`. These two are the entries under "What's included" on the claude.com listing for the Coinbase plugin.